**Building a state machine for a Managed Agents stream with live previews on. Can I rely on event order in a turn?**

On a normal turn, yes. With live previews (incremental assistant text enabled through `event_deltas[]`), Claude Managed Agents emits events in a fixed sequence:

1. `session.status_running`
2. `span.model_request_start`
3. `event_start`
4. `event_delta` events
5. the buffered `agent.message`
6. `span.model_request_end`

The two `span` events mark the start and completion of model inference. The complete message lands before `span.model_request_end`, so on a normal turn your preview has already been replaced when that event shows up. Errors and interruptions are the case to plan for separately: the buffered message may never arrive then, though `span.model_request_end` still does.